# Questions and answers: availability of custom tools for Claude

**Is defining my own tools a beta feature?**
No. Tool definition, which covers writing schemas, describing tools and controlling when Claude calls them, has stable status.

**On which platforms?**
It is stable on the Claude API, Amazon Bedrock, Amazon Bedrock (bedrock-runtime), Claude Platform on AWS, Microsoft Foundry, and both the Anthropic managed and Google managed versions of Claude Models on Google Cloud.

**Which model IDs accept tool definitions?**

| Family | Model IDs |
| --- | --- |
| Fable | `claude-fable-5-2`, `claude-fable-5-1`, `claude-fable-5` |
| Mythos | `claude-mythos-5-2`, `claude-mythos-5-1`, `claude-mythos-5`, `claude-mythos-preview` |
| Opus | `claude-opus-5-6`, `claude-opus-5-5`, `claude-opus-5`, `claude-opus-4-8`, `claude-opus-4-7`, `claude-opus-4-6`, `claude-opus-4-5-20251101` |
| Sonnet | `claude-sonnet-5-6`, `claude-sonnet-5-5`, `claude-sonnet-5`, `claude-sonnet-4-6` |
| Haiku | `claude-haiku-5-5`, `claude-haiku-4-5-20251001` |

**Do the Messages API and Managed Agents handle custom tools the same way?**
They differ. A Messages API request lists definitions in its top-level `tools` parameter, and the application returns each result as a `tool_result` block. With Managed Agents, the tool is declared on the agent with `type` set to `"custom"`, and each call reaches the application as an `agent.custom_tool_use` event.

**What goes into a user-defined tool in `tools`?**
A `name` identifies the tool, a plain text `description` tells Claude what the tool does, when to use it and how it behaves, and `input_schema` is a JSON Schema object for the expected parameters. An optional fourth field, `input_examples`, holds an array of sample input objects that show Claude how to use the tool.

**Can I call a tool `orders.lookup`?**
That name is invalid. Names must match `^[a-zA-Z0-9_-]{1,128}$`, which allows 1 to 128 letters, digits, underscores and hyphens, and no periods or spaces. `orders_lookup` and `orders-lookup` both match.